Ines runs operations at a small logistics firm whose invoices and delivery notes are produced from document templates. The templates use a tag-based language that she only half knows, and she wants Claude to help her with them using an authoritative reference instead of guesswork.

The language is Carbone, a declarative templating language, and the Claude plugin marketplace lists the Carbone Skill as the official Carbone templating reference. According to its listing, the skill gives Claude complete knowledge of the language. The listing names six areas in its summary: tags, loops, conditions, formatters, aggregators and output formats. For Ines, that spans the pieces an invoice template needs, from tags through to loops over line items and totals. She installs the skill from its page at claude.com/marketplace/plugins/carbone-skill and then asks Claude her template questions.